**If I give Claude two fallback models, it fires both at once and takes whichever finishes first, right?**

No, they run one after another. Server-side fallback, in beta on the Claude Messages API, works through the `fallbacks` list in the order you wrote it and stops as soon as a model answers. Take a `claude-opus-5-5` request with this Python argument:

```python
fallbacks=[
    {"model": "claude-opus-5"},
    {"model": "claude-opus-4-8"},
]
```

After a safety classifier refuses the original attempt, `claude-opus-5` goes first. `claude-opus-4-8` runs next only if there is still no answer. Put your preferred model at the top. An entry may also change settings for its own attempt, `max_tokens` being one example. Send the `server-side-fallback-2026-07-01` beta with the request, and list at most three permitted fallback models.